CLAUDE.md, verification skills, permission modes and hooks each get their own lesson in Claude Academy's "Claude Code in action" course. The lesson titles are "A CLAUDE.md that follows", "Verification skills", "Permission modes" and "Hooks". All four are grouped under one heading, so a Claude Code user interested in any of these topics should look in the section named "Configure Claude".